**Who retires the threads that carry a `workflow_run_id`?**

Some child threads in a Claude Managed Agents multiagent session get archived with no request from the developer. These are the ones spawned by a workflow run, where the server executes a program that the primary thread's agent wrote. Trying to archive one manually isn't possible while its run is still open, and it is unnecessary at any point, since the server handles it. They are also exempt from the 25-child-thread limit. Managed Agents is in beta under the header `managed-agents-2026-04-01`.